# Code review: an existing MCP server's sampling request

This review covers a Model Context Protocol (MCP) server that asks the client for completions through `sampling/createMessage`. Sampling is deprecated as of protocol version `2026-07-28`, so the longer-term plan SHOULD be migration to a direct LLM provider API. The server currently sets one parameter besides its messages, and builds this tool result:

```json
{ "includeContext": "allServers" }
```

```json
{
  "type": "tool_result",
  "id": "call_abc123",
  "content": "Weather in Paris: 18°C, partly cloudy"
}
```

**1. `maxTokens` is missing.** This field, the upper limit on generated tokens, is required in a sampling request. The client MUST respect it once set.

**2. `includeContext` uses a deprecated value.** The parameter asks the client to attach context to the prompt. `"allServers"` means context from every connected MCP server, `"thisServer"` means context from the requesting server, and `"none"` means no additional context. The first two are deprecated in the `2026-07-28` specification.

**3. The tool result has the wrong shape.** The `id` field belongs to the model's `tool_use` block, together with `name` and `input`:

```json
{ "type": "tool_use", "id": "call_abc123", "name": "get_weather", "input": { "city": "Paris" } }
```

The result refers to that id through `toolUseId`, and puts its output in a `content` array:

```json
{
  "type": "tool_result",
  "toolUseId": "call_abc123",
  "content": [{ "type": "text", "text": "Weather in Paris: 18°C, partly cloudy" }]
}
```

**4. The design assumes the client remembers earlier messages.** A request's message list SHOULD NOT be retained between separate requests, so the server should not depend on a previous list still being held.